Ines maintains a boat-charter booking assistant and has found Google's data sharing setting on for one Claude model at the US multi-region endpoint. She is hunting for a single project-wide toggle.

The change is made per model. For platforms setting up Enterprise Frontier Safeguards (EFS), a beta that Google Cloud calls Preview, Google's `setPublisherModelConfig` call turns off both data retention and data sharing for one model. It authenticates with a gcloud access token and lists both fields in `updateMask`:

```bash
curl "https://HOST/v1beta1/projects/PROJECT_ID/locations/LOCATION/publishers/anthropic/models/MODEL:setPublisherModelConfig" \
  -H "Authorization: Bearer $(gcloud auth print-access-token)" \
  -H "content-type: application/json" \
  -d '{
    "publisherModelConfig": {
      "claudeFeatureConfig": {"advancedAiEnabled": false},
      "dataSharingEnabledProvider": "MODEL_PROVIDER_UNSPECIFIED"
    },
    "updateMask": "claudeFeatureConfig.advancedAiEnabled,dataSharingEnabledProvider"
  }'
```

For her endpoint, `HOST` is `aiplatform.us.rep.googleapis.com` and `LOCATION` is `us`. She repeats the call for each project, model and endpoint where either setting is on. Anyone using the Cyber Verification Program asks their account team before changing either setting.